**Q: If I mirror transcripts to Redis with the Claude Agent SDK for Python, does my Redis expiry also take care of the transcript files on local disk? Or the other way round?**

Neither one covers the other. A `SessionStore`, such as the reference `RedisSessionStore`, is a backend the SDK mirrors transcripts to. Transcripts on local disk under `CLAUDE_CONFIG_DIR` are swept separately, according to the CLI's `cleanupPeriodDays` setting.

That leaves two retention settings to manage. Use `cleanupPeriodDays` for the local files. For the Redis data, configure key expiration or a scheduled sweep on your prefix, because the adapter never expires keys on its own. The reference S3 and Postgres adapters work the same way: the CLI's local sweep is independent of what they store.